Mateo, a freelance developer building a meeting tracker for a small law-office client, has just entered his server's address in the Zoom configuration. His logs show an incoming request he did not expect, with no meeting details in it, and he wonders whether something is broken.

Nothing is broken. According to the Zoom plugin's webhook verification reference in the anthropics/knowledge-work-plugins repository, Zoom sends a URL validation request when a webhook endpoint is configured. Its JSON body looks like this:

```json
{
  "event": "endpoint.url_validation",
  "payload": {
    "plainToken": "random_token_string"
  }
}
```

The `event` field reads `endpoint.url_validation`, and the `payload` object holds a `plainToken` string. Mateo can spot this request by checking `event`, and his server then has to reply with a hash of that token made with his webhook secret.